An engineer on a real-estate listings product is reviewing a tunnel deployment and went looking for a separate installer image to provision credentials. She could not find one.

With programmatic access (Workload Identity Federation), the Docker Compose file for MCP tunnels on Claude Platform (research preview) defines three services: `setup`, `cloudflared` and `mcp-proxy`. Provisioning belongs to `setup`, which reuses the proxy's image with a different entrypoint. These are the lines that define it:

```yaml
setup:
  image: us-docker.pkg.dev/anthropic-public-registry/images/mcp-proxy@sha256:d243d30642d39857a0579e465cb3b9bf3ae7c1141e83143bb6856777a31467a5
  entrypoint: ["/setup"]
  command:
    - init
    - --api-url=https://api.anthropic.com
    - --output=dir:/data
    - --token-version=1
  profiles: ["setup"]
```

The `init` command talks to `https://api.anthropic.com` and writes its output to `/data`. The service sits in the `setup` profile, and she runs it explicitly once the federation variables are exported:

```bash
docker compose run --rm setup
```